**`injection_location` is updatable**

`injection_location` is the setting on a Claude Managed Agents (beta) environment-variable credential that controls which parts of an outbound request, `header` or `body`, receive the secret. It can be updated on the existing credential. Fields merge individually, so this payload disables body substitution and leaves `header` unchanged:

```json
{"injection_location": {"body": false}}
```

An update that would disable both locations returns 400. The same credential's `secret_name` behaves differently: it is immutable, and changing it means archiving the credential and creating a new one.